A crossword-construction tool asks `claude-opus-5-6` for clue ideas and glues the reply together with `"".join(b.text for b in response.content)`. The one-liner assumes that every item in the reply is a piece of prose, and that assumption is wrong.

In the Anthropic Python SDK, `client.messages.create` returns a response whose `content` is a list of content block objects. The list can hold several kinds, including `TextBlock`, `ThinkingBlock` and `ToolUseBlock`, so reading `.text` on every item is a mistake. Each block has a `type`, and the code should check it before touching `.text`:

```python
import anthropic

client = anthropic.Anthropic()
response = client.messages.create(
    model="claude-opus-5-6",
    max_tokens=16000,
    messages=[{"role": "user", "content": "Write five clues for the word ANCHOR."}],
)
for block in response.content:
    if block.type == "text":
        print(block.text)
```

With the filter in place, the tool prints only the text blocks and passes over the other kinds.